**Context editing and two kinds of compaction under the prefix check**

Context editing and compaction at a token threshold alter only what Claude reads, so neither counts as a change in the prefix check, which models with preserved thinking, such as Claude Opus 5.6, run on the content sent before each thinking block. Once a threshold compaction block exists, the comparison covers:

- `system` and `tools`
- messages from that block on
- with async tools, each tool call still running at that block, and the call's last result before it

On-demand compaction differs: it has separate conditions for kept thinking to stay valid.